**`inline-tools-2026-09-15`: replacing a tool's definition in place**

`inline-tools-2026-09-15` is a beta header that lets a `tool_addition` block carry a whole definition. The block goes in a `system` message appended to `messages[]`:

```python
{"role": "system", "content": [
    {"type": "tool_addition", "tool": {"type": "tool_definition", "definition": {
        "name": "search_database",
        "description": "Call this when the user asks about an order",
        "input_schema": {"type": "object", "properties": {"query": {"type": "string"}}}}}},
]}
```

From that message on, the new definition replaces the earlier one of the same name, and `tools[]` stays as first sent. This works on the Claude API, Claude Platform on AWS, Claude Models on Google Cloud (Anthropic managed) and Microsoft Foundry. During the beta, the computer use and browser use tools can't be defined this way.